To put names beside Claude budgets, a developer at a bicycle courier service plans to join user IDs against the HR spreadsheet. She first needs to know what the budget listing returns so that she can define her types.

The join is unnecessary with the Spend Limits API for Claude Enterprise organizations. `GET /v1/organizations/spend_limits/effective` (scope `read:spend_limits`) returns an object with a `data` array, holding one row per current member, and a `next_page` cursor such as `"page_..."` for fetching further rows. Each row identifies its member through `scope` and through an `actor` object:

```json
{
  "scope": { "type": "user", "user_id": "user_01AbCdEfGh" },
  "actor": {
    "type": "user_actor",
    "user_id": "user_01AbCdEfGh",
    "name": "Jane Smith",
    "email_address": "jane@example.com",
    "deleted": false
  }
}
```

This excerpt omits the monetary fields. The name and email address come straight from `actor`. Her types should treat scope types as an open set and fall through on unknown values.